**Q: Since Rakuten rated Claude Fable 5 so highly, I take it they moved all their workloads onto it?**

They did not. Yusuke Kaji, Rakuten's General Manager of AI for Business, said in Anthropic's July 2026 article, "As a large enterprise, we want to balance intelligence and cost." His team measured task completion ratio alongside cost per task. It then sent Claude Fable 5 the work where the extra capability changed the outcome and let smaller models keep the rest. For Kaji, two things made the math work in Fable 5's favor: it got more done with fewer tokens and fewer wrong turns, and it needed less hand-holding.